One of the shops on Priya's retail analytics platform asks her to correct a single detail in its record. She worries that sending only the corrected value will blank out everything else stored for the shop.

It will not. In the beta User Profiles API, where a user profile is the record of an end customer that a platform serves, Update User Profile changes a profile's details and leaves the fields that are not sent as they are:

```
POST /v1/user_profiles/{user_profile_id}
```

Priya puts the shop's profile ID in the path and sends only the field that needs to change. She does not have to fetch the whole profile and send it back in full. The method is `POST`, the same as for creating a profile; the ID in the path is what makes this call an update to an existing one.